**A 12-character label for each clarifying question (Claude Agent SDK)**

Alongside its full wording, every clarifying question that Claude asks through the Claude Agent SDK comes with a brief label of at most 12 characters. "Which sections should I include?" can be labeled "Sections", and a question about output format can be labeled "Format". An application finds this label on each entry of the `questions` array in the `AskUserQuestion` tool input, in the field called `header`:

```json
"header": "Sections"
```